How was Claude Fable 5.1 evaluated for safety, and what was decided about its deployment? The same two questions can be asked about Claude Mythos 5.1, which shares the specifications and pricing of Claude Fable 5.1. For either model, the answers are in one place: the system card that Anthropic published for the two together, at https://www.anthropic.com/claude-fable-5-1-mythos-5-1-system-card.